**Q: My understanding is that agents and hooks are the exception in a Cowork plugin, and the choice depends on the need. Right?**

Yes. In Phase 2, Component Planning, Anthropic's create-cowork-plugin skill labels agents "uncommon" and hooks "rare," and it maps each need to a component type. Skills fit specialized knowledge that Claude loads on demand, or actions the user initiates. MCP servers fit integration with external services such as databases, APIs and SaaS tools. Agents fit autonomous multi-step tasks such as validation, generation or analysis. Hooks fit things that should happen automatically on certain events, such as enforcing policies, loading context or validating operations. Claude makes these choices from the answers gathered during the Discovery phase.